A logistics company runs self-hosted Claude Managed Agents on Docker Compose to draft shipment exception reports. An upgrade went badly, and the operator is going back to the previous version. She pastes commands from her current runbook, and they refer to a service and an admin tool by names that the older version doesn't use.

Commands in a rollback must use the names of the release being restored. Two renames matter:

| Rolling back to | Current name | Name to type |
| --- | --- | --- |
| 0.15.0 or earlier | `cma-server` (Compose service) | `cma-onprem` |
| 0.14.0 or earlier | `cma-server-admin` (command) | `cma-onprem-admin` |

The cutoffs differ. Returning to 0.15.0 changes only the Compose service name, and the admin command stays `cma-server-admin`. Returning to 0.14.0 changes both. Restarting the server on either of those old releases therefore looks like this:

```bash
docker compose restart cma-onprem
```